**Briefing: who stays in control of Claude Cowork at Miro**

Three Miro employees told Anthropic how people keep control of Claude Cowork, which completes tasks autonomously using files and tools it has been given access to. Their remarks cover access, evidence, decisions and support.

**Access.** Betty Woods, Scaled Success Lead for Global Programs, described the permissions this way: "You pick which folders and tools Claude can reach, and it can't touch anything outside that." She learned this after a slow start. Fear of accidentally deleting something or sending an unintended email made her afraid to connect Gmail and Google Drive, which postponed some workflows, until reading about the permission structure removed the concern completely.

**Evidence.** On the team of Kate Hostetler, Senior Product Marketing Manager, Claude must link each factual claim to its origin, whether a webpage, a doc or a Slack message, because such claims have to trace back to something real. "Making everything checkable matters more the more people are building," she said.

**Decisions.** Hostetler added that the final call on anything external still belongs to a human. Nicole Judson, Influencer Marketing Manager, divides her own work similarly: Cowork takes the volume and she takes every high-stakes call. She attributes her trust in the output to that human presence and to the high level of specificity she built in.

**Support.** Woods's top recommendation for a team adopting Cowork is to nominate a few champions. They stay on top of updates, pass along only what colleagues need to know, and field questions first, which she said makes adopting a powerful new tool feel a lot less overwhelming.